**Two interchangeable caller strings in `allowed_callers`**

`allowed_callers`, the Claude API field listing which contexts can call a tool, accepts `"code_execution_20260120"` and `"code_execution_20260521"` as equivalent values for programmatic tool calling. Whichever of those two code execution tool versions a request uses, it satisfies a tool that lists either string. The response does not echo the declared version: its blocks always tag the caller as `code_execution_20260120`. A tool defined with the first line below therefore produces the `caller` shown in the second.

```json
"allowed_callers": ["code_execution_20260521"]
```

```json
"caller": { "type": "code_execution_20260120", "tool_id": "srvtoolu_abc123" }
```